Whenever the main model declines a request, a Python patent-search assistant shows its user a 400 error from the backup model. The same backup works when it's called directly with simpler settings.

Claude's client-side refusal fallback middleware (beta) retries refused requests on backup models but doesn't adapt settings to them. An effort level or `speed` that the fallback model doesn't support is sent along and produces that model's 400 error. The remedy is to set these on the fallback entry: a value replaces the request's value, and `null` removes the field.

```json
{"model": "<backup model>", "speed": null}
```

One setting is adjusted automatically. A request's `thinking: {"type": "between_tools"}` is sent as `disabled`, unless the entry's own `thinking` applies.

On streamed requests in TypeScript, C#, Java and Ruby, only an entry's `model` and `speed` take effect. Python, Go and PHP apply every field.